**Q: I'm trimming my Claude Code GitHub Action workflow. `id-token: write`, `actions: read` and the checkout step look like boilerplate. Safe to delete?**

Each has a specific job, so don't treat them as filler. These are the lines in question:

```yaml
permissions:
  id-token: write
  actions: read
steps:
  - uses: actions/checkout@v6
    with:
      fetch-depth: 1
```

`id-token: write` is required for the Action's default GitHub App authentication, so keep it if you rely on that default. `actions: read` is what allows Claude to read CI results on pull requests. The `actions/checkout` step puts a local copy of the repository on the runner, which gives Claude the files to work in. The snippet shows only these three pieces; the interactive `@claude` workflow also grants write access to `contents`, `pull-requests`, and `issues`.